**I'm on a Max plan and use Claude Code and Cowork every day. Where do I turn on Shop Pay in those?**

You can't turn it on in either of them right now. Shop Pay, which is Shopify's wallet, is available only in Claude Duet. It isn't available in Claude, Cowork, or Claude Code for now.

Claude Duet is a research preview offered on Pro and Max plans in the US. Your Max plan is one of the eligible plans, so if you're in the US, Claude Duet is the place to connect Shop Pay and have purchases you approve paid through it. Someone outside the US, or on a plan other than Pro or Max, doesn't have access to Shop Pay in Claude Duet.